**Q: Our Claude support chatbot gives correct answers, which is great, but I have no idea whether customers come away happy. What should I measure?**

Two metrics cover that. Sentiment maintenance assesses whether Claude keeps or improves the customer's sentiment over a conversation. Run sentiment analysis tools at the beginning and again at the end of each conversation, then compare. The goal is maintained or improved sentiment in 90 percent of interactions.

The customer satisfaction score (CSAT) measures how satisfied people are with the chatbot interaction, and it is usually collected through surveys after the interaction ends. Aim for a CSAT of 4 out of 5 or higher. Both belong to the criteria for judging the business impact of using Claude for support.